**My MCP server needs a token. I was about to put it next to the URL in `mcp_servers` when creating my Claude Managed Agents agent. Which key do I use?**

Don't put it there, because the agent's `mcp_servers` declaration carries no authentication. Credentials for MCP server URLs are kept in a vault, a separate store that you create and add credentials to. The session attaches the vault. With the Python SDK's beta API, and `agent`, `environment` and `vault` already created:

```python
session = client.beta.sessions.create(
    agent=agent.id,
    environment_id=environment.id,
    async_tools={"type": "enabled"},
    vault_ids=[vault.id],
)
```

The agent says which server exists (type, name and URL), and the session supplies the credentials through `vault_ids`. That parameter is a list, so a session can attach more than one vault.